When someone wants Claude to act inside a web browser for them, reading a page, clicking its elements and moving from site to site, the tool for the job is a browser extension called Claude in Chrome. Whether members of a Team or Enterprise organization can install it is up to the organization's owners, who also set the sites that Claude may reach.